**Spend is approved. Should I go big and benchmark everything for solid numbers?**

*Years of load testing taught me that more samples beat fewer.*

For a Claude API latency question, pick the cheapest timed run that can still answer it, since every request in the run costs real money. The run has to be large enough to settle the question and needs to go no further than that.

Before starting, state the plan in one line: what will run, how many requests it sends, roughly how long it takes, and which credential variable and base URL it will use. Check those last two against the application's own config or code, because in a Claude Code session the shell may hold Claude Code's own values.